The "SPA (React/Next) Overlay Gotcha" is a pitfall described by the `zoom-meeting-sdk-web-client-view` skill in the partner-built Zoom plugin. It affects single-page apps that use Zoom Meeting SDK Web Client View. After a join, the user sees a blank or black area, or the app shell, where the meeting UI should be. The Zoom UI can be rendering behind the app layout. The remedy is to make sure that `#zmmtg-root`, the main meeting container, occupies the viewport and is above other fixed elements.